**Q: Which models do threshold compaction on Google-managed Google Cloud, or on Foundry hosted on Anthropic?**

Seventeen models support it, and the list is the same for Claude Models on Google Cloud (Google managed) and Microsoft Foundry (hosted on Anthropic). Threshold compaction, in which the API automatically summarizes older context at a token threshold, is in beta through the Messages API for:

- Claude Fable 5.2, Fable 5.1 and Fable 5
- Claude Mythos 5.2, Mythos 5.1 and Mythos 5
- Claude Opus 5.6, Opus 5.5, Opus 5, Opus 4.8, Opus 4.7 and Opus 4.6
- Claude Sonnet 5.6, Sonnet 5.5, Sonnet 5 and Sonnet 4.6
- Claude Haiku 5.5

Claude Mythos Preview and Claude Haiku 4.5 are not on this list.